A batch of extraction calls to Claude Haiku 5.5 may include some that a safety classifier declines. The client can't count on the Claude API to fall back on its behalf, because this model has no server-side fallback. Detecting and handling the declined calls is the job of the application's code. The signal to test for in each response is the stop reason, which appears as `stop_reason: "refusal"`.